Matching a Zoom App's symptom to a likely cause narrows debugging quickly. OAuth that loops or fails points to a mismatch in redirect, state or scope. When an API is unavailable, the app may be in the wrong running context, or the capability may not have been granted. A panel that stays blank sends the developer to the domain allowlist, HTTPS and CSP headers. In the Zoom Apps SDK preflight runbook of the partner-built Zoom plugin for Claude, this mapping is named the Fast Decision Tree.